`attested`, `changed`, and `renewed` are the `action` values for saves of a Security posture attestation in the Activity Feed of Anthropic's Compliance API. `attested` is limited to a security control that had no attestation. `changed` marks a new save with a different value. `renewed` marks a new save with the same value, so `status` equals `previous_status`. After a `lapsed` activity (an automatic ending), a same-value save is `renewed`, not `attested`. One dated exception exists: on or before October 23, 2026 (UTC), `changed` could also cover a same-value save.